# Upload it or inline it? Two routes for a local PDF in the `ant` CLI

A PDF on disk can reach the Claude API through the `ant` command-line tool in two ways, and each spells the path differently.

| Goal | Where the path goes | Spelling |
| --- | --- | --- |
| Upload the file | A flag that takes a file path | Bare path |
| Place its contents in a body field | A stdin document or a structured flag value | Quoted, with `@` in front |

**Uploading.** The `--file` flag expects a path already, so no prefix is needed:

```bash
ant files upload --file ./report.pdf
```

**Inlining.** A file reference is an `@`-prefixed path that the CLI replaces with the file's contents. This Messages API call has Claude read a scan. Its `content` array holds a `document` block and then a `text` block with the instruction:

```bash
ant messages create \
  --model claude-opus-5-6 \
  --max-tokens 1024 \
  --message '{role: user, content: [
    {type: document, source: {type: base64, media_type: application/pdf, data: "@./scan.pdf"}},
    {type: text, text: "Extract the text from this scanned document."}
  ]}'
```

No encoding step comes before that command. The CLI works out the file type and converts binary files to base64 itself. If you want to fix the encoding instead, `@data://` forces base64 and `@file://` forces plain text.

The same reference syntax works in a JSON or YAML document on standard input, where a line such as `system: "@./prompts/researcher.txt"` loads a prompt from disk. That route carries a warning. The document can name any file that you can read, and the CLI sends what it finds in the request, so accept a stdin document only from a source that you trust as much as your own command line.